# How Claude handles external links from MCP Apps

An MCP App is an app that a connector embeds in Claude. When the app wants to send the user to a web page outside Claude, it issues a `ui/open-link` request. By default, Claude doesn't navigate right away. It first shows a confirmation modal titled **Open external link**, which displays the destination URL. The modal exists so that an embedded app can't silently redirect the person using it.

The request can end in several ways:

- **The user confirms.** The link opens in a new tab.
- **The user dismisses the modal.** On the web and in Claude Desktop, the app receives a result with `isError: true`.
- **Claude refuses without asking.** On the web and in Claude Desktop, while an approval request is waiting, Claude can turn down the `ui/open-link` request without displaying the modal at all. The result again has `isError: true`.

Because the last two outcomes produce the same flag, `isError: true` alone doesn't prove that the user saw and declined a prompt.

## Who can skip the modal

A connector published in the Connectors Directory can declare a set of trusted destinations, called its allowlist, that open immediately. This option belongs to directory connectors only. Custom connectors and locally configured servers have no way to declare an allowlist.

Being in the directory is the starting point, and two further conditions apply to every individual link. The destination has to be on the connector's allowlist, and the `ui/open-link` request has to come after a real user gesture in the app, such as a button click. Meeting just one of the two conditions doesn't bypass the modal.